**One setup command for Linux servers and Mac laptops alike?**

*I'd like a single line in our onboarding notes that readies any machine for memory stores on a self-hosted Claude Managed Agents worker (beta).*

You'll need two paths. On your Linux servers, run this before starting the worker:

```bash
sudo mkdir -p /mnt/memory && sudo chown "$USER" /mnt/memory
```

It creates the parent directory for memory stores and hands ownership to `$USER`, the goal being that the worker's user can write there. The Mac laptops must skip it. Their root volume is read-only, so `mkdir` is unable to create `/mnt`. macOS has its own procedure instead, which creates `/System/Volumes/Data/mnt/memory` and defines `/mnt` as a symbolic link through `/etc/synthetic.conf`.